**I'm a bit wary of adding things nobody else uses. Someone told me the Superpowers plugin has passed a million installs. Is that right?**

Yes. The Claude marketplace listing for Superpowers showed 1,009,371 installs, which is just over one million. Keep in mind what the number measures: it is an install count displayed on the listing page, so it reflects the figure shown at that time. The plugin behind it is described on the listing as a core skills library for Claude Code, covering test-driven development, debugging, collaboration patterns and proven techniques.